# Code review: a curl call that updates a Claude Tag Bundle credential

A teammate submitted this shell command to rename a Bundle credential, the secret that a Claude Tag Bundle holds for an outside service, through the Claude API's beta Update Bundle Credential endpoint:

```bash
curl https://api.anthropic.com/v1/organizations/claude_tag/bundles/$BUNDLE_ID/credentials/$CREDENTIAL_ID \
    -H 'Authorization: Bearer $ANTHROPIC_API_KEY' \
    -d '{"display_name": "Internal billing API"}'
```

**What is right.** The URL has the correct shape. This endpoint takes a POST, with the Bundle's identifier after `bundles/` and the credential's identifier after `credentials/`. The JSON body carries just the field being changed.

**Quoting of the key.** The header should read `Authorization: Bearer` followed by the API key, but single quotes stop the shell from expanding `$ANTHROPIC_API_KEY`. Double quotes fix it.

**Body type.** The draft never says that its body is JSON. Anthropic's example request declares this with `Content-Type: application/json`.

**Version and beta headers.** The endpoint lists `anthropic-version` and `anthropic-beta` as optional headers, yet Anthropic's example sends both: `anthropic-version: 2026-10-21` and `anthropic-beta: experimental-claude-tag-2026-10-21`. The reviewer asked for the script to match that example.

The approved version:

```bash
curl https://api.anthropic.com/v1/organizations/claude_tag/bundles/$BUNDLE_ID/credentials/$CREDENTIAL_ID \
    -H 'Content-Type: application/json' \
    -H 'anthropic-version: 2026-10-21' \
    -H 'anthropic-beta: experimental-claude-tag-2026-10-21' \
    -H "Authorization: Bearer $ANTHROPIC_API_KEY" \
    -d '{"display_name": "Internal billing API"}'
```